Seeing fresh objects in your bucket after you attach a second workspace doesn't tell you that the second workspace's change is live, when the first one is already sending data there. Under Claude Platform's Enterprise Frontier Safeguards (EFS) beta, which can keep Sealed Safety Data in a bucket in your own cloud account, the arrival check can't settle this case. Hold real traffic to the newer workspace and put the question to your Anthropic account team.